`crossSessionInbound` matters for messages arriving from other Claude Code sessions. When no value for it applies, Claude Code holds a `SendMessage` message from another session for your approval, with exceptions. This safeguard stays active in `bypassPermissions` mode and in interactive terminal plan-mode sessions where bypass permissions are available. Claude Code can deliver a message without asking when the sending session identifies itself as also bypassing permission prompts. If you leave the permission mode while messages are held, it re-applies the inbound rules and delivers any held message they now accept.